**`phone.md` in the Zoom plugin**

`skills/rest-api/references/phone.md` is the Zoom Phone API reference file in the rest-api skill of the Zoom plugin, a partner-built Claude plugin kept under `partner-built/zoom-plugin` in the anthropics/knowledge-work-plugins GitHub repository. The file describes itself as the "Authoritative endpoint inventory for Phone." It mirrors the official Zoom API Hub OpenAPI document for the Phone product area, and its tables give a method, path, summary and operation ID for each endpoint.